Inside a chip fabrication company, staff refer to machines, process steps, and defects by internal nicknames that appear nowhere in public writing. The developer of its troubleshooting assistant, built on the Claude API, keeps a hand-edited synonym table so lookups find the right incident reports, and the table never catches up.

The lookups depend on text embeddings, which represent text numerically so semantic similarity can be measured. Anthropic offers no embedding model, which leaves the choice of provider to the developer. For this company, the selection factor to study is customization: whether a provider offers continued training on private data, or specialization of a model for a very specific domain. Either option can improve performance on unique vocabularies such as these nicknames.

The developer can ask several vendors, including Voyage AI by MongoDB, which options they support, and weigh the answers alongside training data and inference performance.